After a two-minute setup of Anthropic's corporate-legal plugin, an in-house M&A lawyer finds that a draft disclosure schedule doesn't look like the ones his team produces. He wonders whether something broke.

The likely cause is a default setting. When the quick start path of the plugin's cold-start-interview skill finishes, the skill has Claude tell the user that it used "sensible defaults for materiality thresholds, disclosure schedule format, and board-minutes format." The same closing message explains: "When a skill's output feels off, that's usually a default you should tune — it'll tell you which."

The quick path asks only about role, practice setting, integrations and active modules, so those three items were never collected from him. He can supply his real format by running `/corporate-legal:cold-start-interview --full`, or redo a single part with `/corporate-legal:cold-start-interview --redo <section>`.